**Order of shutdown for an async Java client**

At shutdown, an application using the Anthropic Java SDK should let its outstanding asynchronous Claude API calls complete first and close the client second. For message requests, that means waiting on each pending `CompletableFuture<Message>`, such as one returned by `client.async().messages().create(params)`. Reversing the order puts unfinished calls at risk of failing with `RejectedExecutionException`.